The `pause_turn` value of `stop_reason` marks a long-running web search turn that the Claude API has paused. Continue by putting the paused assistant message, unchanged, into a new request, shown here in Python:

```python
if response.stop_reason == "pause_turn":
    messages.append({"role": "assistant", "content": response.content})
    response = client.messages.create(
        model="claude-opus-5-6",
        max_tokens=4096,
        messages=messages,
        tools=[{"type": "web_search_20250305", "name": "web_search"}],
    )
```

Requests that enable Resumable Messages, which are in beta, continue with the response's resumption token. Omitting the token from a continuation request that enables Resumable Messages can return a 400 error.